A language-exchange app launches on Claude Fable 5.2 on Monday, and one known bug remains: the code rewrites the system prompt when a learner changes level mid-chat. The developer asks whether such requests should fail or carry on.

The setting `thinking.block_binding.prefix_mismatch_behavior` decides this. It applies when a request fails the prefix check, meaning `system`, `tools`, or earlier messages changed and thinking blocks were sent back afterward.

- `"error"`, the default, returns a 400 error. It suits code where a mismatch can only mean a bug.
- `"drop_block"` drops the affected blocks and continues without that reasoning. It requires `thinking-binding-controls-2026-08-01` in the `anthropic-beta` header.

For Monday, `"drop_block"` keeps chats running, but only as a stopgap while the prompt edit gets fixed, because dropping blocks can raise output tokens. Either choice needs monitoring: the developer watches the 400 errors or the `input_transformations` entries.